**If I turn off one part of the browser toolset, does Claude still see it and just get told no?**

The model isn't shown it at all. The browser toolset in the Claude Messages API (`browser_toolset_20260801`) is one `tools` entry covering a family of members, and each member can be overridden under its name in `configs`. The `enabled` setting there, an optional boolean or null, decides whether the member is offered to the model. When `enabled` resolves to false, the member is withheld from the schema that the model is served.

Be careful about assuming a starting state. The default for `enabled` is set per member, so there is no single value to rely on across the browser toolset. If a member's availability matters to your application, set `enabled` explicitly.